About 100 input tokens for a sample with a few flat values, and about 200 for a sample with nested objects: those are the approximate amounts to budget per sample when showing Claude example tool inputs. The cost arises because the samples are included in the prompt along with the tool's schema. It applies to each object listed in the `input_examples` field of a tool definition in a Claude API request.